**Our nightly Compliance API Security posture job finds an attestation that has no matching event in our SIEM. Can I just insert a synthetic event so the two sides line up?**

Keep that record out of your activity store. The daily Security posture check compares the attestation activities that your security information and event management (SIEM) system has stored from the Activity Feed with the endpoint's current results. When one of those two sources lacks something, you record a placeholder, which stands in for the missing piece. Placeholders are kept apart from your stored activities. For an attestation with no activity, the placeholder is built from the response entry and marked as having no activity, and a real activity replaces it if one with the matching time arrives.